**Q: If my TRES export has dozens of issues, the analyzer won't list every one up front, will it? I assume there's some cap.**

Correct. The tres-report-analyzer skill in the TRES Finance plugin for Claude Code sets two limits on the findings summary Claude writes. The total response should stay under 500 words, unless the user asks for more detail. And when a report yields many findings, Claude is told to prioritize the top 5 and to mention "N more items" that the user can ask about. With twelve findings, for instance, the summary would cover five and note seven more. To see the rest, ask about those remaining items or request more detail, which lifts the word limit.